Two requirements stay fixed no matter where an organization reviews the Safety Cases that Anthropic sends it. First, the Compliance API has to be switched on before anything else is set up. Second, no request goes out without an `anthropic-version` header. Both hold on Claude Models on Google Cloud (Anthropic managed), on Claude Platform on AWS, and on the Claude API, the three places where the Safety Cases API is offered in beta.